A construction group hands out freshly imaged laptops, and some site managers log in to Claude Desktop with personal accounts on day one. This happens even though the Enterprise owner turned on the beta organization setting "Limit Claude Desktop to allowed organizations (shadow IT)".

The gap comes from timing. That setting takes effect on a computer only after a member signs in to the organization there, starting the next time the app opens. To block personal accounts and other organizations before anyone signs in, an administrator sets the policy key `forceLoginOrgUUID` through MDM (mobile device management). Login then fails for an account outside the listed organization or organizations.

The group also has two subsidiaries with separate organizations. When the organization setting allows more than one, the same list of allowed organizations should be set in each organization. Organization settings controls need Claude Desktop 4.29.0 or later.